Automation that may later remove Claude's access from a Slack channel needs a value from the attach response. In the beta Claude Tag API (Claude Enterprise organizations only), detaching a Bundle, a named set of access, requires the Bundle's ID and the response's `id`. For a channel, that response also contains `slack_channel_id`, `created_at`, and `type` set to `"slack_channel"`. The object is called the Bundle target.